**Q: We have an agent-owned remote session that a few teammates all talk to. Going through its Compliance API transcript, I see some turns and permission answers with no `sent_by_user_id`. Why would that be missing?**

There are two separate causes in the Claude Compliance API's remote session messages response. First, several people may take part in an agent-owned session, and `sent_by_user_id` can be null when a turn cannot be attributed to one human account, for example because no sender was recorded.

Second, entries for a permission request or answer follow a narrower rule. On those, the field is set only where `decided_by` is `user`. `decided_by` says who answered a permission request, so answers with `service` (Anthropic decided) or `none` (nobody answered) carry no user ID.